Halfway through a multi-step search, a used-textbook marketplace's assistant sometimes needs its next call to Claude set up differently from the first one. The Go developer's workaround is clumsy: abandon the run, copy the conversation out and start over with fresh settings.

The tool runner in the Anthropic Go SDK (`BetaToolRunner`, the beta helper that automates the Claude API's tool-use loop) makes that unnecessary. It has a public field named `Params`, and changing it lets your code adjust the request that the runner sends next.

This works together with stepping. Advance the runner with `NextMessage()` or iterate over it with `All()`, read the message that came back, and modify `Params` before moving on if that message calls for it. The marketplace keeps one runner for the whole search, and the runner still handles the tool calls.